Extended thinking, the Claude API mode that sets a fixed thinking budget with `budget_tokens`, is the option for models where adaptive thinking isn't available. Claude Opus 4.5 and Claude Haiku 4.5 have only this mode, so keep the budget on them until you move to a model with adaptive (effort-controlled) thinking. Claude Opus 4.5 is itself deprecated. A Python SDK request to Claude Haiku 4.5:

```python
client = anthropic.Anthropic()

response = client.messages.create(
    model="claude-haiku-4-5-20251001",
    max_tokens=16000,
    thinking={"type": "enabled", "budget_tokens": 10000},
    messages=[{"role": "user", "content": "What is 25% off $120?"}],
)
```